The WebSocket endpoint of Simple Chat App, a Claude Agent SDK demo in the GitHub repository anthropics/claude-agent-sdk-demos, is `ws://localhost:3001/ws`. Two message types travel from client to server over it:

```
{ type: "subscribe", chatId: string }
{ type: "chat", chatId: string, content: string }
```

The `subscribe` message subscribes the client to a chat. The `chat` message sends a message, carrying the text in `content`. Each type identifies its chat with a `chatId` string.